**Ad-hoc targets in the MCP Inspector**

An ad-hoc target is a single server named directly on the `mcp-inspector` command line, in place of a `--catalog` or `--config` file. The Model Context Protocol (MCP) Inspector accepts it in two forms: a positional command for a stdio server, or a URL. An ad-hoc target cannot be combined with either file flag.

```bash
mcp-inspector node build/index.js                              # stdio, positional
mcp-inspector --server-url https://api.example.com/mcp --transport http
```